A real-estate brokerage's admin has two integrations to set up in Claude Tag. For DocuSign he holds a private key. For a listings data vendor he was given a client ID and a secret. Neither is a ready-made token.

Both fit a custom connector, Claude Tag's form for services with an HTTP API that aren't in its connector list, with different choices under **Credential type**:

* **OAuth 2.0 JWT bearer** is for APIs that accept a JWT signed with your private key in exchange for an access token. DocuSign is an example.
* **OAuth 2.0 client credentials** is for machine-to-machine OAuth with a client ID and secret, which matches the listings vendor.

When the choice is unclear, the service's API authentication docs name the flow it expects.